Which event should a dashboard listen to if it needs to flag declined turns in Claude Managed Agents? A safety classifier's refusal closes the turn and puts the session into the idle state, so the report arrives with that change of state, on the event named `session.status_idle`. An idle event is not automatically a refusal, though. Flag the turn only when `stop_reason.type` or `stop_details.type` equals `refusal`, and test both fields.